**Can I trigger the summary myself and say what matters?**

*I'd rather not wait for Claude Code to summarize on its own at a random moment mid-task.*

Yes. Compaction, the summarizing of your conversation, normally happens automatically as the conversation approaches the auto-compact window, but `/compact` starts it on demand. You can run it alone or add a focus:

```
/compact focus on the API changes
```

The usual caveat about compaction still holds when you run it by hand: instructions you gave only in conversation may not survive. Project-root CLAUDE.md and auto memory do survive, so place anything Claude must keep following in the CLAUDE.md at your project root.